**A designer on my team built a lovely design system in Claude Artifacts, and I'd like it preselected for everyone. I'm the Primary Owner. What has to happen, and in what order?**

There are three steps on Team and Enterprise plans. First, ask the designer to invite you in the design system's Share dialog at the highest access level, because even an Owner or Primary Owner needs that invitation before sharing someone else's design system with everyone. Second, share it with everyone in your organization. Third, set it as the organization default, which is the design system preselected when users start a new artifact. The order matters, since a design system must be shared with everyone before it can become the default.